Nadia sells commercial cleaning contracts and copies details by hand among HubSpot, Calendly, Docusign, and Gmail. She linked all four to Claude months ago and wonders whether a hands-off assistant could use them too.

Claude Duet can. It works with the connectors, meaning the links between Claude and your apps, that you've already connected in Claude. Examples include Gmail, Google Calendar, Google Drive, Slack, QuickBooks, HubSpot, Docusign, and Calendly. Because Claude Duet runs on your Claude account, those connectors are there from your first message. To manage access, go to your Claude settings.

Claude Duet is designed to ask before it sends a message or signs a document. It is a research preview that requires an invitation, a Pro, Max, or Ultra plan, and an account in the US, India, Indonesia, Brazil, or Japan.